HCLTech's dedicated Anthropic Business Unit and Center of Excellence, described in Anthropic's October 21, 2026 announcement, was to give clients a place to try Claude before deploying it. Anthropic said HCLTech's forward-deployed engineers would set up secure sandbox environments, and that clients can use these to test Claude against their own systems and data.